**Decision guide: which resource to open for Claude Skills**

Skills are packages of instructions, executable code and resources that give Claude specialized capabilities for particular tasks. The README of the Claude Skills Cookbook, in Anthropic's `anthropics/claude-cookbooks` repository, sorts its outside resources into three groups: documentation, support articles, and community and support. The right one depends on the question.

**For a user guide to working with Skills,** read the Claude support article "Teach Claude your way of working using Skills," at https://support.claude.com/en/articles/12580051-teach-claude-your-way-of-working-using-skills.

**For making a skill interactively,** read the second support article, "How to create a skill with Claude through conversation," at https://support.claude.com/en/articles/12599426-how-to-create-a-skill-with-claude-through-conversation. The cookbook's README describes it as an interactive skill creation guide. These two articles make up the whole of the README's support-article list.

**For reference documentation,** the README gives two links. The Claude API Documentation is at https://docs.anthropic.com/en/api/messages, and the Skills Documentation is at https://docs.claude.com/en/docs/agents-and-tools/agent-skills/overview.

**For worked examples of custom skills in code,** use the cookbook's own Notebook 3, `notebooks/03_skills_custom_development.ipynb`, which builds a financial ratio calculator and a brand guidelines skill and covers best practices and security considerations.

**For help from the community or support,** two channels are listed: Claude Support at https://support.claude.com and the repository's GitHub Issues page at https://github.com/anthropics/claude-cookbooks/issues. Questions about the cookbook can also be checked against its FAQ at `docs/FAQ.md`.